**Q: Ten turns ago I appended a system message asking for French replies. I assumed mid-conversation instructions expire after a turn, yet Claude is still getting it. Bug?**

This is the default behavior of the Claude Messages API. A mid-conversation `role: "system"` message with no `clear_at` field is treated as `clear_at: "never"`. With that value, the model receives the message's text at its position on every request that includes it, so the instruction applies from that point onward.

To get an instruction that lasts a single turn, you have to opt in by setting `clear_at` to `"next_user_message"`. That option is in beta and requires the `mid-conversation-system-clear-at-2026-08-21` beta header. To override the French instruction now, append a newer system message, since later system messages take precedence over earlier ones when they conflict.